A customer who is unable to sign in might seem to have an Account problem, but when a software defect is what blocks the login, the ticket belongs under Bug. Likewise, a message that combines a defect report with a request for a new capability is filed with the bug as its primary category. The principle behind the login rule, that root cause drives the category, comes from the category determination tips of the ticket-triage skill, which Anthropic publishes for Claude in the customer-support plugin of its knowledge-work-plugins repository on GitHub.